**Updates for Mac users who have no admin rights**

None of the teachers at Fiona's school has an administrator account on their Mac, and she doesn't want to walk from room to room typing a password for every Claude Desktop update. For her third-party (3P) deployment, the answer is the installer that she chooses. On a Mac where the `.pkg` of Claude Desktop 7.37095.0 or later was installed, a user with a standard account gets automatic updates with no administrator prompt.

Fiona deploys that `.pkg` through her MDM (device management) system and leaves auto-update on. Two exceptions remain. macOS can still ask for an administrator's name and password on Macs that several people use. It can also ask on Macs with a bootstrap server or the admin console, until the app has downloaded that configuration once for the user.